If a report on Claude API latency shows a single configuration that is both faster and more expensive, its reader cannot separate the seconds gained by paying more from the seconds gained by changes that added nothing to the bill. The contribution of those other changes disappears inside one number. Placing the best result at no more than today's cost beside the paid result fixes this, and where one configuration is the best on both counts the report says so. Omitting that comparison is the failure mode called leading with the paid lever, a lever being any change that can be tried to cut latency.